**Q: For `channelId` in the social-content-engine skill's HubSpot post request, I can just pass `INSTAGRAM`, can't I?**

No, the platform name won't do. According to the social-content-engine skill in Anthropic's Small Business plugin, `channelId` on a HubSpot social post is the HubSpot Social account ID. The skill finds it by retrieving the connected accounts:

```
GET /marketing/v3/social/channels
```

Claude is told to match the account by its `type`, one of `INSTAGRAM`, `FACEBOOK`, `TWITTER` or `LINKEDIN`, and then use that account's `id` field as the `channelId` in `POST /marketing/v3/social/posts`. So `INSTAGRAM` helps locate the right account, while the value sent with the post is the account's `id`.